**Inheriting an Anthropic Terraform configuration: what success messages leave out**

Two reassuring outputs from the Anthropic Terraform provider can hide leftovers. Check both when you take over someone else's configuration.

**"No changes" doesn't cover extra workspaces on a federation rule.** Terraform defends the workspaces that it declares. If someone disables a rule in a workspace named by an `anthropic_federation_rule_workspace`, the next `terraform plan` reveals it and the next `terraform apply` turns the rule back on there. The reverse goes unchallenged: a rule enabled by hand in some other workspace stays enabled, and an ordinary plan finds nothing to report.

Order matters on your first day:

1. Run `terraform plan -refresh-only` before any apply. A workspace added outside Terraform shows up in the rule's `workspace_ids` attribute.
2. Note what you find. The next `terraform apply` stores the updated list in state, and later plans no longer show the difference.
3. For earlier additions that an apply has already absorbed, turn to the Compliance API, which records each enabling or disabling and the person who made it.

If the rule has `applies_to_all_workspaces` set to `true`, these outside changes only edit the list, because the rule is enabled everywhere already.

**A successful destroy doesn't cover archived memory stores.** Once someone archives a Claude Managed Agents memory store outside Terraform, Terraform no longer manages it. Your predecessor's `terraform destroy` could have finished cleanly and still left the store and its remaining documents behind. Find such stores through the API by listing stores with `include_archived`, take each ID, and delete the store through the API.